Three things can explain why a Microsoft Purview label entry from Anthropic's Compliance API shows a GUID with no readable name beside it. The entry may come from the Activity Feed, which doesn't return the name, unlike file metadata and chat messages, which can. The file may have been uploaded before December 9, 2026. Or it may be a newer file that stores no name. In this Claude Enterprise beta, the field that holds the file's stored name when it exists is `label_name`.